**Q: Could a web page sneak instructions into Claude's memory notes in Claude Desktop on 3P? What guards against that?**

In Claude Desktop 20.12914.0 or later on third-party (3P), a check runs before Claude saves a memory note in the Claude tab. A Claude model on your organization's inference provider examines the note for planted instructions, such as ones from a web page, and Claude doesn't save a note that fails. Each check sends the whole note to your provider and counts toward the user's token limit.

If the check doesn't finish within 10 seconds, or the provider answers with an error, Claude saves the note anyway, unless `skillScanningEnabled` is set to `true`.